An organization that wants to set up MCP connectors across its whole Claude Team or Enterprise account, with its identity provider (IdP) handling the provisioning, can sign up for an Anthropic feature built for that job. Because the feature is in beta, signing up means completing a waitlist form on claude.com, found at claude.com/form/ema-waitlist. Anthropic calls the feature enterprise-managed auth.